**New to running this. The startup log of my self-hosted Managed Agents server says `the database has not applied`, and risk detection isn't in the console. What do I do?**

That message points to the database tables, and the fix is to run the migration again. Pick the steps for your deployment.

On Kubernetes, apply the change as you would after a settings edit. That step runs the migration for you.

On Docker Compose, run these two commands in order:

```bash
docker compose up -d
docker compose restart cma-server
```

For any other deployment, run the migration directly and then restart the servers:

```bash
cma-server migrate
```